**Telemetry setup in the Claude Code ROI Measurement Guide**

The Claude Code ROI Measurement Guide (anthropics/claude-code-monitoring-guide on GitHub) includes a telemetry setup that its README calls a "Complete Prometheus and OpenTelemetry configuration." Three files in the repository make up the Docker Compose and metrics collection setup:

- `docker-compose.yml`
- `prometheus.yml`
- `otel-collector-config.yaml`

Setting up telemetry is one part of the guide's walkthrough for measuring return on investment (ROI) from Claude Code usage.